According to the worked example of the social-content-engine skill in Anthropic's small-business plugin, a second Canva rate-limit error in one session stops the run. The sample run never hits a second error, but Claude would have asked:

```
Canva is rate-limiting us. Where things stand:
  Generated:  posts 1-4 (12 designs)
  Remaining:  posts 5-6 (6 designs not yet generated)

  1. Drop to one candidate each for the last two — finishes now
  2. Pause and resume in an hour when quota refills
  3. Stop here and move to captions with what we have
```

A candidate is one alternative design for a post.